To show onboarding for a tool that can be reached only through Zapier, Anthropic's Small Business plugin uses an invented HVAC repair business whose owner struggles mainly with scheduling. That owner relies on ServiceTrade for field service, and in the transcript Claude says there is no built-in ServiceTrade connector "but it's on Zapier." This scenario is Branch C of the happy-path example file for the `smb-onboard` skill, headed "Owner's tool has no native connector, connects through Zapier."